A Go service at a furniture-assembly help desk updates several settings on a Claude workspace in a single call. The response reports that some changes might have been saved and others not, and the developer starts sketching code to work out which ones landed and resend only the rest.

That code isn't needed. For Admin API workspace requests involving customer-owned storage with Enterprise Frontier Safeguards (beta), the first step is to read the response's message. If it says to set `safeguards_storage` to `none` first, the developer does so. The field is spelled `SafeguardsStorage` in Go and C#, and `safeguardsStorage` in Java and PHP.

Then the same request goes out again, unchanged. Changes that were already saved aren't repeated. One case is different: a create request that returns `workspace_created_incomplete` shouldn't be resent, because that makes a second workspace.